After some weeks on default settings, an employment counsel at a university press wants the tool to reflect how his office really reviews terminations. The full path of the `cold-start-interview` skill in the claude-for-legal `employment-legal` plugin is described as taking 15 minutes. Beyond the quick path, it adds his real termination review triggers and high-risk flags extracted from prior memos, offer-letter and severance templates, state-specific handbook supplements, worker-classification defaults and leave-tracker integration. Having chosen quick setup earlier does not lock him in, since he can run either of these commands:

```
/employment-legal:cold-start-interview --full
/employment-legal:cold-start-interview --redo <section>
```

The first runs the whole interview and is available at any time. The second redoes one part, which suits him if only a single area of his setup needs changing.